**Q: I spotted `disableDesktopLocalSessions` and a few other keys listed under Claude Desktop v4.23118.0. Do older clients ignore them?**

No. Claude Desktop v4.23118.0 (2026-11-05) added four keys to the configuration reference, but earlier versions already read them:

- `disableDesktopLocalSessions` (boolean) disables local Code sessions.
- `sshConfigs` (Beta, `object[]`) defines SSH connections.
- `disableWslSessions` (boolean) blocks WSL sessions.
- `claudeCodeProcessWrapperEnabled` (boolean) uses Claude Code's corporate launcher.

In JSON, the first two go under `codeSurface` and the other two under `workspace`:

```json
{
  "codeSurface": { "disableDesktopLocalSessions": true },
  "workspace": { "claudeCodeProcessWrapperEnabled": true }
}
```

`disableWslSessions` has a JSON form too, but it is read from an MDM profile only.